**Q: I'm new to this. My understanding is that the Claude Agent SDK sits on top of Claude Code and is meant for building your own agents. Have I got that right?**

Yes. The Claude Agent SDK is a collection of tools that helps developers build agents on top of Claude Code. Spotify is one example of a company that used it this way. According to Anthropic's customer case study, Spotify integrated the Claude Agent SDK into its Fleet Management infrastructure in July 2025 to create a background coding agent. Fleet Management is Spotify's framework for applying code changes across many repositories at once, and the agent works there autonomously from a natural language prompt to a merged pull request.